**New Claude user here! A friend said she fires off questions to Claude on her iPhone through Siri and search. What do I actually say or tap?**

She's using the "Ask Claude" intent, a Claude for iOS feature on iOS 18 and above that works without opening the app. There are three simple ways to try it. With Siri, ask it to "Ask Claude", and you'll be prompted for the message you want to send. In Spotlight search, type "Ask Claude" to send a query quickly. If the thing you want to ask about is text on your screen, select it and use the Share menu to send it straight to Claude. Each message counts toward your overall usage limit.